**Using log-wrapper.sh in a hook's command field**

log-wrapper.sh, an example logging wrapper for debugging Claude Code hooks, is put to use by prepending it to the tool call in the hook's `command` field. Anthropic's example is a PreToolUse hook whose matcher, the filter for which tools trigger the hook, is "Bash". The name `your-tool-command.py` is a placeholder for your own script.

```json
{
  "hooks": {
    "PreToolUse": [
      {
        "matcher": "Bash",
        "hooks": [
          {
            "type": "command",
            "command": "log-wrapper.sh your-tool-command.py"
          }
        ]
      }
    ]
  }
}
```